An urgent email can land in your inbox without Claude Duet telling you about it. The reason is timing: this proactive agent, which is in research preview, reviews your connected accounts at set intervals, and a message that comes in between checks can go unnoticed. Missing something in that gap is one of the known limitations of the Claude Duet research preview.